`create` and `archive` on `client.organization.workspaces` begin and end a Claude Platform workspace's active life in the Anthropic Python SDK. Both need Admin API credentials. The result of `create` has `id` and `name`, and the result of `archive` has `id` and `archived_at`. Archiving cannot be undone. Within seconds it archives every Developer API key created for that workspace, and keys scoped to the organization can no longer act in it. The default workspace cannot be archived.

```python
import anthropic

client = anthropic.Anthropic()

created = client.organization.workspaces.create(name="Production")
print(created.id, created.name)

archived = client.organization.workspaces.archive("wrkspc_01JwQvzr7rXLA5AGx3HKfFUJ")
print(archived.id, archived.archived_at)
```